Dozens of call sites in a car-dealership CRM each follow their Claude request with the same extra line, `message.Validate();`, to confirm that the reply has the expected types. New hires keep forgetting to add it. A single setting in the Anthropic C# SDK replaces the habit.

The `ResponseValidation` option checks upfront that responses are completely well-typed, as an alternative to calling `Validate` on every response. Turning it on for the client covers the calls made through that client:

```csharp
using Anthropic;

AnthropicClient client = new() { ResponseValidation = true };
```

Without either check, the SDK doesn't throw when a mismatched response arrives, which is a rare event. It raises `AnthropicInvalidDataException` only once the code directly accesses the affected property. For one call rather than the whole client, the option can also be set through `WithOptions`.